A permission policy in Claude Managed Agents (beta) determines whether a tool call waits for approval from your client. With `always_ask`, the tool call needs your permission. With `auto`, it needs your permission in one case only: the server evaluated the call and reached no determination. In a multiagent session, a subagent's request for that permission is cross-posted to the primary thread, which is the session-level event stream.